A **revoked CA** (certificate authority) on a Claude Enterprise MCP tunnel breaks every install that still uses it, and requests on those installs fail immediately. The failure lasts until an Owner adds the CA again or you replace the CA. When cleaning up after a wrong tunnel domain or ID, compare CA fingerprints across the wrong tunnel's installs first, so that you know whether another install there depends on the CA.